# Briefing for team leads: Anthropic's advice on maintaining CLAUDE.md

**Subject.** CLAUDE.md is a configuration file that Claude Code reads for project-specific context, and it can sit in a repository root to be shared with a team. This briefing summarizes the closing recommendations of Anthropic's guide to the file, published November 25, 2025.

**Purpose.** The guide states that "CLAUDE.md files turn Claude Code from a general-purpose assistant into a tool configured specifically for your codebase."

**Starting scope.** A team should begin simply, covering basic project structure and build documentation. Later additions should come from friction points that the team actually meets in its workflow.

**What good files contain.** Anthropic's position is that the most effective files address real problems. Examples include recording commands that get typed again and again, writing down architectural context that would otherwise take ten minutes to explain, and setting up workflows that prevent rework. The contents should match the team's real way of building software, and the guide rejects theoretical best practices that sound good but don't match reality.

**What must stay out.** Sensitive information, API keys, credentials, database connection strings and detailed security vulnerability information do not belong in CLAUDE.md. The warning carries extra weight when the file is committed to version control. Because the file becomes part of Claude's system prompt, the guide's standard is to handle it as documentation that could be shared publicly.

**Upkeep.** Setup is not a single task to be completed once. The guide gives three reasons for ongoing customization: projects change, teams learn better patterns, and new tools join the workflow. It says a well-maintained file evolves with its codebase and keeps reducing the friction of working with AI assistance on complex software.